**Can I see what subagents are saying when I consume Claude Code's stream-json output?**

*My script reads stream-json from Claude Code. How do I get the subagents' text and reasoning into that stream too?*

Claude Code 2.1.211 (July 15, 2026) added two ways to do this. One is the `--forward-subagent-text` command-line flag, and the other is the `CLAUDE_CODE_FORWARD_SUBAGENT_TEXT` environment variable. Either one includes subagent text and subagent thinking in the stream-json output. Pick the flag if you control the command line, or the variable if you configure Claude Code through its environment. Both arrived in 2.1.211, so check your installed version first:

```bash
claude --version
```